**Q: When Claude makes an incident chart with claude-tag-oncall, I assume it pastes the chart code into the Slack thread and Slack draws it?**

No. The charts reference in Anthropic's claude-tag-oncall plugin says chart source is never pasted, because Slack renders none of it. Claude is told to render everything itself: it fetches the data with whatever tools the session holds, draws the figure with a plotting library such as matplotlib, saves a PNG and uploads that file. When there are several images, they go up together in a single file-upload call, never one call per image. What appears in the thread is a finished picture.